`format: vertex-raw-predict` connects a self-hosted Claude Managed Agents server to a model gateway that accepts the `rawPredict` format of Claude Models on Google Cloud (Google managed). `url` is the gateway's `rawPredict` route and must end in `/{model}:rawPredict`. A `model_map` value can't contain a colon. The server sends the gateway's own credential from the `credentials` block and gets no Google credential.

```yaml
inference:
  gateway:
    url: "https://llm-gateway.example.com/v1/projects/my-project/locations/global/publishers/anthropic/models/{model}:rawPredict"
    format: vertex-raw-predict
    model_map:
      claude-opus-5-6: "claude-opus-5-6"
```